A screenwriting tool lets guest collaborators follow an agent's drafting session. To keep them passive, the developer allowed broad access and denied `aws-external-anthropic:Create*`, `Delete*` and `Archive*`. Guests could still post into the conversation and remove attached resources. On Claude Platform on AWS, those writes belong to the IAM action `UpdateSession`, which none of the three wildcards match. It authorizes:

```text
POST   /v1/sessions/{id}
POST   /v1/sessions/{id}/events
POST   /v1/sessions/{id}/resources
POST   /v1/sessions/{id}/resources/{id}
DELETE /v1/sessions/{id}/resources/{id}
POST   /v1/sessions/{id}/threads/{id}/archive
```

Sending events, adding or deleting session resources and archiving session threads all remain allowed under the developer's policy. Denying `UpdateSession` closes these routes.